**Q: Checking something: with claude-for-legal's `reg-feed-watcher`, an aggregator article alone can't put an item in the "Always material" tier, can it?**

That's right, it can't under the skill's instructions. The `reg-feed-watcher` skill in the regulatory-legal plugin sorts items into materiality tiers based on your configured threshold. Items from commentators and aggregators such as Lexology or JD Supra count as secondary sources, because they report on regulatory action without being the primary source. The skill tells Claude not to classify a secondary-source item as "Always material" on its own strength. Claude is to bump it down a tier until the primary source is located, so the lower rating is tied to finding the regulator's own publication.